**An unfamiliar sealed folder on a Mac**

While tidying her home directory, Ingrid, a freelance analyst working for a Google Cloud shop, finds a folder named `.credentials.json.sealed` in Claude Code's configuration directory and wonders what created it.

It comes from in-app sign-in. For organizations that use the Enterprise Admin Console, Claude Code keeps in-app Google, Workforce Identity, and Entra ID sign-ins in its credential store. On macOS, the tokens sit in an encrypted file in that folder, and the store holds only the key for the file. Claude Code deletes the file after 30 days without use, so a long gap between Ingrid's contracts removes it.

For in-app Workforce Identity sign-in, which Ingrid uses, Claude Code stores the Google Cloud access token and the identity provider's refresh token, if the provider returns one. It doesn't store the identity provider's ID token.